**Q: With a GitHub MCP server in the picture, which component actually hits the GitHub API? Trying to trace where the data comes from.**

The MCP server does. In the Model Context Protocol (MCP) flow, the MCP client sends a `CallToolRequest`, the message that asks for a tool to be run, and the MCP server then makes the real API call to the external service. For a user asking about their repositories, that is a call to GitHub to fetch them.

On the way back, GitHub returns the repository data to the MCP server. The MCP server wraps it in a `CallToolResult` and sends it back through the chain, via the MCP client, to your application's server. At that point your server holds the data and can make its follow-up request to Claude.